A translation agency runs two sites. Its brochure site allows styles written directly in the page, while its client portal sends a header that forbids them. One developer has to get the same AI login control styled on both.

The control is the Claude button of Claude Platform OAuth, a prerelease Beta Service whose behavior can change. Its CSS is supplied as a `<style>` block, `claude-button.html`, and that block goes in the page's `<head>`. The brochure site can paste it there unchanged.

On the portal, the Content Security Policy doesn't allow inline styles, so the rules from the block go into the portal's own style sheet instead. All of them move: `.claude-button`, `.claude-button-dark`, the link-state, hover and `:focus-visible` rules, and those for `svg` and `path`. The HTML is identical on both sites, an `<a class="claude-button">` element placed where the button appears.